No rejection message arrives when your team's answer to a Safety Case breaks a format rule, so you have to spot the symptom yourself. In Enterprise Frontier Safeguards (beta), a Safety Case asks your team to investigate messages, and one way to answer is a JSON response file in `review-responses/`. Give Anthropic's scheduled check a day. If the case hasn't closed by then, review the file against the validity rules and write a replacement. The symptom appears in the Safety Case file as `status.type` still equal to `open`.